A $5B all-stock acquisition is the sample deal that the Claude marketplace uses to show accretion/dilution analysis in a banking plugin. The prompt is worded "Run an accretion/dilution analysis for a $5B all-stock acquisition", and it illustrates how a user asks for this analysis of an acquisition. The use it belongs to is Merger Model, part of the Investment Banking plugin for Claude.